**I saw Affinity on the Claude marketplace. What is it, exactly?**

Affinity's entry on the Claude marketplace is an integration between Claude and the Affinity by Canva desktop app. The listing pitches it with the line "Spend more time on your craft by automating repetitive tasks with Claude and Affinity". Underneath, it is built on the Affinity MCP server, the component that connects Claude to the Affinity desktop app and gives Claude a set of tools for working with it. The listing names two main uses: automating repetitive work such as naming layers or batch image edits, and creating new Affinity tools and workflows that can be saved and reused. The server runs locally on your device.